Whether Claude will be used by one person or by a whole team decides which paid plan to consider. An organization that wants to use Claude with its team is directed to the Team and Enterprise plans. An individual consumer paying for personal use is the intended subscriber of Claude Max, the paid plan offered in 5x and 20x usage tiers.